Marta is building a desktop viewer in Qt on Linux for a telehealth startup, and she wants to show a remote participant's camera in a label widget. Frames arrive through an SDK callback, but the widget should be updated on the main thread. The Video SDK for Linux architecture guide in the partner-built Zoom plugin (repository anthropics/knowledge-work-plugins) solves this with Qt signals and slots. One class inherits both `QWidget` and `IZoomVideoSDKRawDataPipeDelegate`, the interface that receives raw frames. It converts each YUV frame to a `QImage` and emits a signal, which the guide describes as thread-safe.

```cpp
class QtVideoRenderer : public QWidget, public IZoomVideoSDKRawDataPipeDelegate {
    Q_OBJECT
signals:
    void frameReceived(QImage frame);
    
public:
    void onRawDataFrameReceived(YUVRawDataI420* data) override {
        QImage img = ConvertYUVToRGB(data);
        emit frameReceived(img);
    }
};

connect(renderer, &QtVideoRenderer::frameReceived, 
        this, [this](QImage img) {
    videoLabel->setPixmap(QPixmap::fromImage(img));
});
```

The slot attached with `connect` sets the pixmap on the main thread.